**Are prompt caches shared across Claude models? I'd expect my fallback model to hit the cache that the refusing model built.**

They aren't shared. A prompt cache belongs to one model, so the model that takes over a refused request can't read what the first model cached. The retry writes the conversation to the fallback model's own cache, and it is charged separately at that model's prices, on top of any charge for the refusal. Claude Platform offers fallback credit for this case: it bills the part of the conversation that was already cached at the read price instead. Server-side and client-side fallback apply the credit for you. If you write the retry yourself, send the token from the refusal to redeem it.